**Committing `claude-lock.json`**

`claude-lock.json` belongs in version control. The Anthropic CLI's `ant apply` (2.18.0 or later) stores the ID of each Claude Managed Agents resource there, and the next run relies on it to update those same resources instead of creating duplicates. The first run writes the file wherever the command is executed, so run it from the repo root. Resources made in the Console, with `ant beta:agents create` or through an SDK cannot be adopted, and a file that describes one of them creates a second copy.